**Fallback credit error: request body does not match**

```text
fallback_credit_token: request body (including render-shaping fields such as tool_choice/thinking) does not match the original refused request
```

This 400 `invalid_request_error` occurs in Claude's fallback credit beta (`fallback-credit-2026-07-01`) when a retry tries to redeem a refusal's token. It has two causes. If you appended the partial response and it doesn't match or isn't accepted, resend the request without the assistant message and keep the token. If a field, a message or a beta differs from the refused request, restore it or retry without the token.